**Referencing files with spaces and `~/.claude/*` files in Claude Code**

Editing an agent, an output style or a slash command got easier on August 18, 2025, when Claude Code 1.0.84 began suggesting `~/.claude/*` files. On the same date, 1.0.83 handled files whose paths contain spaces. Earlier, on August 7, 2025, version 1.0.70 allowed such references within the arguments of a slash command. All three changes belonged to one feature, the @-mention.